# Prompt review: asking Claude for an invoice dashboard

A freelancer uploads an invoice file to Claude and drafts this request:

> Make my invoices into a spreadsheet.

The draft leaves three things unsaid.

**The business and its metrics.** A good dashboard request tells Claude what the business is and which numbers matter, supplies the invoice data, and asks for a dashboard that supports business decisions. The draft names no metric at all.

**The features.** A prompt can list the spreadsheet features wanted: sparklines (small trend charts that sit inline in the sheet), visualizations of trends over time, filtering and sorting, and cell comments that explain nuances in the data. Some advanced features require Claude to use a software package, a kind of specialized tool kit. For spreadsheet files, naming the Python package `xlsxwriter` in the prompt enables sparklines, advanced conditional formatting and sophisticated chart styling.

**The look.** Visual style can be specified directly, down to the accent color, spacing and typography.

A revised version covers all three:

> I'm a freelancer, and I'm uploading this year's invoices. Build a dashboard with total income, income by month and clients ranked by how much they've paid, so I can make better business decisions. Add sparklines and visualizations of trends over time, let me filter and sort invoices, and leave cell comments wherever you notice nuance in the data. Use a "quiet luxury" editorial aesthetic: a muted sage green accent, abundant whitespace and restrained typography. You may need to write a Python script using xlsxwriter to get the sparklines working.

The last sentence matters because sparklines are among the features that mentioning `xlsxwriter` enables.